When a finished contract review has to reach a reader outside the legal team, Anthropic's claude-for-legal repository has a skill intended for that moment. The same skill is meant to respond to phrases such as "explain this to procurement", "non-legal summary", "summarize for the business" and "write this up for [stakeholder]". That skill is stakeholder-summary, found in the commercial-legal plugin, and it turns the review into a short summary for the business reader.